**Isolating Claude Code's work in a git worktree**

To have Claude Code work on a GitHub pull request or GitLab merge request in an isolated git worktree, give it the request's URL or `#<number>`. It fetches the request from `origin` and branches the worktree from there. For work that doesn't begin from a PR or MR, provide a plain name, or none at all and let Claude Code pick one. All of these values go to the `--worktree` flag, whose short form is `-w`. Running `claude -w feature-auth` places Claude in a worktree that follows the pattern `<repo>/.claude/worktrees/<name>`.